Wen's script has been collecting audit events from Claude for Government without trouble. She adds a step that fetches cost figures with the same credential, and the new step fails with a 403 error while the old one keeps working.

That pattern points to what her admin API key was allowed to read. Audit events come from the Compliance API, and usage and cost reports come from the Analytics API. A key that reads just one of them receives a 403 from the other, in either direction.

Since a key's choices are locked at creation, Wen asks an Owner for a new key. In the organization admin portal, at **Settings > Admin API keys**, the Owner selects both **Compliance activity feed** and **Usage and cost reports** under **This key can read**. Each choice needs its setting on: **Compliance API** and **Analytics API**.